After an upgrade from Claude Opus 4.8 to Claude Opus 5, the maintainer of a museum audio-guide script writer notices that Claude is now reasoning before it answers. The Java request builder sets a model, a token limit and a user message, and has never mentioned reasoning at all.

The default changed between those models. On Claude Opus 4.8 and Opus 4.7, omitting `.thinking(...)` in the Claude API Java SDK meant no thinking. On Claude Opus 5, thinking is on by default: the same omission runs adaptive thinking, in which Claude decides when and how much to think. Adding this line is equivalent on Opus 5:

```java
.thinking(ThinkingConfigAdaptive.builder().build())
```

To return to answers without thinking on Claude Opus 5, the maintainer sends `ThinkingConfigDisabled`. Opus 5 accepts it only at effort `HIGH` or lower, and returns a 400 when it is paired with `XHIGH` or `MAX`.